Every Friday a construction project manager posts a status update to his crew's chat, and it arrives as one dense block of text. Site names, dates and open items blur together, and people miss details. He wants a more organized way to present the message.

The RingCentral Chat plugin for Claude can send Adaptive Cards to team chats in RingCentral Team Chat. Adaptive Cards are a way to present messages that the plugin's listing describes as rich, interactive and structured. His weekly update can go out as such a card in place of a plain paragraph, sent from within Claude. The Claude marketplace listing places this feature under "Rich Content & Adaptive Cards," and the plugin's tools include one named `manage_adaptive_card`. Because the connector is in Beta, its functionality and server features may evolve based on community and user feedback.